Owen is debugging a payment form in a Claude Code terminal session. A little earlier he added a plugin to his claude.ai account, and now a line appears in the session:

```text
Plugins changed. Run /reload-plugins to activate.
```

He wonders whether something went wrong and whether he has to stop working.

The message is a notice about synced plugins, which are plugins that come from a claude.ai account and appear in terminal sessions on Claude Code v2.1.273 or later. Claude Code can show it when it syncs an added or removed plugin into an interactive session.

Owen has two choices. To load the change now, he runs `/reload-plugins` in the session that showed the message. If he would rather finish the bug first, he leaves it, and the change loads the next time he starts Claude Code.